**When a widget is superseded from another conversation**

An MCP App widget in Claude can mark itself superseded, meaning replaced by a newer copy, because of a copy that lives in some other conversation. This is possible when the widgets use an unchanging `BroadcastChannel` name and their iframes have an origin common to several conversations and tabs of the connector. Such sharing is not the default. It can arise when the app's resource sets a fixed value for `_meta.ui.domain`.